`next_page` is the pagination field in a List Plugin Versions response from the Claude Plugins API (`GET /v1/organizations/plugins/{plugin_id}/versions`). Its value is either a string token, such as `page_MjAyNi0wOS0xNlQxNDowNTowOVo`, or null. Supplying the token as the optional `page` query parameter in the following request retrieves the next page of data. `page` has a maximum length of 2048. The Plugins API is restricted to Claude Enterprise organizations and excludes those with HIPAA readiness enabled.